Safety Case notifications don't come from Anthropic when a customer holds their own bucket under Enterprise Frontier Safeguards (EFS) on Claude Platform. To learn that a case has arrived, the customer sets up alerts for new files in their Amazon S3 or Google Cloud Storage bucket. The company that linked the workspace should explain this during setup, since the customer is also the one who has to answer the case.